An agritech firm uses Claude Models on Google Cloud (Anthropic managed) and wants its crop-data agent to run analysis code on the firm's own machines. The developer plans to start a ready-made worker from the command line, or from Python if that fails.

Neither route is available on this platform. Self-hosted Claude Managed Agents environments are supported there, but the pre-built workers are not: `ant beta:worker` and the Python, TypeScript and Go SDK helpers, including `EnvironmentWorker`, don't support Claude Models on Google Cloud (Anthropic managed).

The firm has to write its own worker, the process that polls Anthropic's work queue and executes tool calls, and have it call the Environments Work endpoints directly. Their reference is at `https://platform.claude.com/docs/en/api/beta/environments/work.md`. This custom worker authenticates with Google Cloud credentials and needs `roles/claude.user` on the project. Environment keys generated in the Console don't work on this platform.